**Why a C# thread stream hasn't reached the API yet**

A C# developer who asks a message thread helper for a streamed turn, stores the result in a variable and never reads from it will see no request leave the application. In the Claude C# SDK, reading the stream is what triggers the request. This timing applies to `thread.SendStreaming(...)`, the C# streaming method for message threads, which are in beta under the header `message-threads-2026-08-12`.